Turning existing hooks on or off interactively is the job of `/hookify:configure`, while seeing every configured hook is done with `/hookify:list`. New hooks come from `/hookify`, which works from explicit instructions or from analyzing the conversation, and an explanation of usage appears with `/hookify:help`. Together these four make up the command set of Anthropic's hookify plugin.